To keep Claude for Intune available while shutting out Claude for iOS, Claude for Android, and Claude in mobile browsers, an organization picks Block unmanaged apps. To cut off Claude for Intune too, it picks Block all mobile apps. Leaving all four usable means choosing No restriction. Because Claude Duet's mobile apps count the same as Claude for iOS and Android, both blocking choices stop them. These three choices are the options of the Mobile app restriction setting on Claude Team and Enterprise plans.